**Q: My parser for the Claude API cost report blew up because it expected `amount` to be a float. Aren't all the cost fields numbers?**

Only one of them is. In the example response for the beta Get Cost By Dimension endpoint (`GET /v1/organizations/analytics/cost`), each row's figures sit in a `cost` object, which looks like this:

```json
{
  "amount": "41280.000000",
  "currency": "USD",
  "list_amount": "51600.000000",
  "requests": 128
}
```

Both `amount` and `list_amount` are decimals encoded as JSON strings, which is why they appear in quotes. The `currency` field is also a string, `"USD"` here, while `requests` is a plain JSON number. Read the two amounts as strings first and convert them to a numeric type in your own code before adding or comparing them.